One step of the "Exploring AI's Impact on Your Curriculum" exercise, found in Claude Academy's teaching AI Fluency course, deals with a question that students ask: "Why learn XYZ when AI can do it?" Here XYZ stands for a topic or skill from the educator's own field. The educator works with Claude through specific examples of that question and develops answers that are compelling and specific to the discipline.